The claims `iss`, `aud`, `token_use`, `exp`, `iat` and `agent_id` each have a test to pass before an MCP server or gateway accepts an agent identity token from self-hosted Claude Managed Agents. `iss` must equal your issuer URL and `aud` the receiver's own audience. `token_use` must be `agent`. `exp` must be in the future, while `iat` must not be. An access rule must allow `agent_id`. These tests apply on top of a verified signature and a correct token header.